An e-learning company checks its quiz banks with parallel Claude agents. Its code trims long job lists to a limit, and nobody notices that the final chapters were never reviewed.

In Anthropic's Python orchestration mode example for the Claude API (`claude-opus-5-6`), `MAX_TOTAL_SUBTASKS` caps how many subtasks one call to the Workflow fan-out tool may queue. `run_workflow` trims the list and counts the remainder:

```python
subtasks = all_subtasks[:MAX_TOTAL_SUBTASKS]
dropped = len(all_subtasks) - len(subtasks)
```

The accepted subtasks run and the result is not marked as an error. If `dropped` is above zero, a note leads the output, giving the number of subtasks that were not run and ending "rerun them in a follow-up Workflow call". The cap applies per call. A production harness would also track total subagents across the session and enforce a hard limit.